# Worked example: filing one newsletter in the Claude Agent SDK email-agent demo

This TypeScript handler belongs to an Action, a one-click chat operation defined by Actions Specification (v2) in the email-agent demo of anthropics/claude-agent-sdk-demos. It looks up an email, marks it read, archives it and reports back, using the `ActionContext` object that every handler receives.

```typescript
export async function handler(
  params: Record<string, any>,
  context: ActionContext
): Promise<ActionResult> {
  const email = await context.emailAPI.getEmailById(params.emailId);
  if (email === null) {
    context.log("Newsletter not found", "warn");
    return { success: false, message: "That email could not be found" };
  }

  await context.markAsRead(params.emailId);
  await context.archiveEmail(params.emailId);
  context.notify("Newsletter archived", { priority: "low", type: "success" });

  return {
    success: true,
    message: "Archived the Morning Brew newsletter",
    data: { emailId: params.emailId },
    refreshInbox: true
  };
}
```

Reading goes through `context.emailAPI`. The null check is there because `getEmailById(id)` resolves to an `Email` or to `null`. Its siblings `getInbox({ limit?, includeRead? })`, `searchEmails(criteria)`, `searchWithGmailQuery(query)` and `getEmailsByIds(ids)` resolve to arrays.

Changes to mail are made directly on `context`, not on `emailAPI`. Besides the two calls above, `starEmail`, `unstarEmail` and `markAsUnread` take an email ID, while `addLabel` and `removeLabel` take the ID and a label. New mail goes out through `sendEmail`, with `to`, `subject` and `body` required.

For `notify`, priority is `"low"`, `"normal"` or `"high"`, and type is `"info"`, `"success"`, `"warning"` or `"error"`. The levels for `log` are `"info"`, `"warn"` and `"error"`, so the warning value is spelled differently in the two calls.

Both return paths supply `success` and `message`, the required parts of `ActionResult`. The `data` and `refreshInbox` fields are optional, as is `suggestedActions`.